Suppose a test run of an Agent Skill shows Claude omitting a validation step or choosing a library that the Skill did not call for. An evaluator files that under instruction following, which checks how accurately Claude adheres to the Skill's directions. If the run instead ends with a report that lacks data or is badly formatted, the finding belongs to output quality, the dimension concerned with whether the Skill's results are correct and useful.